**Did `HttpRequest.baseUrl()` become an `Optional` like the other getters?**

Many getters in the Claude Java SDK release for API version `2026-10-21` now return `Optional`, including `body()` on `HttpRequest`. I assumed `baseUrl()` went the same way and that I could pass an `Optional<String>` to the builder as well.

**Answer:** Neither assumption holds. `HttpRequest.baseUrl()` keeps its `String` return type, and the value is now never `null`, so you can drop null checks around it. The builder became stricter: the `baseUrl(Optional<String>)` overload is removed, and `baseUrl(String)` doesn't accept `null` anymore. Give the builder an actual string:

```java
HttpRequest request = HttpRequest.builder()
    .method(HttpMethod.GET)
    .baseUrl("https://api.anthropic.com")
    .build();
```